No external data fetch is needed when the data is written into the HTML as JavaScript variables, and that is how the `/build-dashboard` skill stores it. The charting library, Chart.js, is loaded from a CDN and used for every chart. Changing a filter dropdown refreshes the charts and tables together. Viewers also get sortable columns, tooltips on hover, and comma, currency and percentage formatting. The skill is part of the Data Analyst plugin in Anthropic's anthropics/knowledge-work-plugins repository.